**Q: I added a second folder through `additionalDirectories`, and it has its own CLAUDE.md. I figured that would be enough to load it, but is there another step? Claude Agent SDK for TypeScript.**

There is one more step. Version 0.2.20 of the Claude Agent SDK for TypeScript added support for loading CLAUDE.md files from directories specified in the `additionalDirectories` option, and it required an environment variable as well. Set `CLAUDE_CODE_ADDITIONAL_DIRECTORIES_CLAUDE_MD=1` in the `env` option:

```ts
env: { CLAUDE_CODE_ADDITIONAL_DIRECTORIES_CLAUDE_MD: '1' }
```

Check three things in your project: the SDK is at 0.2.20 or later, the folder appears in `additionalDirectories`, and the variable is set to `1` in `env`. Listing the folder without the variable doesn't meet the requirement.